**What exactly do Claude's organization cost and usage endpoints include if the org pays per seat on Claude Enterprise?**

Usage credits only. On seat-based Claude Enterprise plans, that limit applies to both Usage and Cost Analytics API endpoints, `GET /v1/organizations/analytics/cost` and `GET /v1/organizations/analytics/usage`. It matters when you fall back on them to work out per-token rates by dividing cost amounts (cents) by the matching token counts, because the reports may not give you enough to derive a rate. If they don't, get the rates another way: read Anthropic's Pricing page if you can reach it, or ask the people who own the account for the current rates. A rate recalled from memory is not a valid substitute.